**Q: As I understand it, running `/performance-review` in the Adspirer Search Ads plugin won't alter anything in my campaigns. Have I got that right?**

You have. The `/performance-review` command in the Adspirer Search Ads plugin for Claude is read-only, so it reports on your campaigns without changing them. What it produces is a scorecard covering your Google Ads and Microsoft Advertising campaigns, with results compared against the previous period. Alongside that comparison, the scorecard lists the top problems and the next actions. Those next actions appear as part of the report, and the command does not carry them out, because its role is limited to reading and summarizing.